More room to revise can be granted to a Claude Managed Agents agent that works toward a rubric-graded outcome. By default such a run has 3 iterations, each graded by the harness, and you may raise that number as far as 20 but no higher. The setting travels in the kickoff event itself: add `max_iterations` to the `user.define_outcome` event, next to `description` and `rubric`. For five iterations, the Python dict includes this line:

```python
"max_iterations": 5,  # optional; default 3, max 20
```